Some inputs report setup and run time as a single figure, and some plants have no map from machine class to work center in their Plant context. The claude-for-manufacturing consolidated dataset handles both gaps with nulls that are explained. For lumped time, `actual_setup_hours` and `actual_run_hours` are left null and `confidence_reason` records that the split is unknown. For a missing map, `cell` is null and the report states this. One location field on `routings` and `operation_actuals` may not degrade this way: the required pair `work_center` / `work_center_verbatim`.